**`modelUsage` on `SDKResultMessage` (TypeScript Agent SDK)**

`modelUsage` is a map from model name to `ModelUsage` totals on `SDKResultMessage`, the final result message in the TypeScript Agent SDK. When a `query()` call resumes an existing session, the map also includes the per-model totals restored from that session's earlier calls. In streaming-input sessions the figures accumulate from turn to turn, so the newest result already holds the running total. Keep the latest value and don't add results together:

```typescript
import { query } from "@anthropic-ai/claude-agent-sdk";

let latest;
for await (const message of query({ prompt: "Hello" })) {
  if (message.type === "result") latest = message.modelUsage;
}
```